# Briefing: dates and details in a subpoena triage

**Subject:** The `/subpoena-triage` skill in the litigation-legal plugin of Anthropic's claude-for-legal repository

**What gets extracted.** The skill has Claude pull these key fields from a served subpoena:

- Issuing authority: which court, which agency, or counsel if civil
- Issuing party, if civil
- Case or matter caption
- Document categories sought, as a numbered list
- Testimony topics for a deposition (Rule 30(b)(6) designations)
- Deadline for response or objection, computed from the date served under the applicable rule
- Production date
- Geographic scope: custodians, locations and systems
- Custodian of record, meaning the company's witness or signatory

**The trap in the objection deadline.** Objection deadlines often run from the earlier of two dates: the compliance date, or a fixed number of days after service. The skill therefore warns against defaulting to a single number without checking the applicable rule and its local variant.

**What goes on the calendar.** Four deadlines are calendared as an immediate action item:

1. The response deadline. If more time is needed, a meet-and-confer (a discussion with the other side) to extend it is standard.
2. The objection deadline, under the federal or state rule plus any local variant.
3. The production date, which governs if no objections succeed.
4. The motion-to-quash window. A motion to quash asks the court to set the subpoena aside, and timing is critical when that path is pursued.

**When testimony is sought.** A third-party deposition subpoena asks for an employee to testify. The skill lists scope, relevance and burden as its issues, notes that a motion to quash is possible, and says witness preparation is required. For this type, the testimony topics field applies and the fourth deadline may come into play.